Enterprise Frontier Safeguards is a program in which Anthropic approves the entity behind a user profile and may also approve any of the features the program offers. To learn where a profile stands in it, a platform using the Claude platform's User Profiles API reads a `status` field and a `features` map of `UserProfileEfsFeature` objects. Both belong to the object called `UserProfileEfsProgram`.